Before customers can pay Anthropic directly for Claude usage in a platform's product, several pieces have to exist: a button in the product that begins the link (for example "Link your Claude organization," built with Anthropic's branding samples), one user profile per paying customer organization, and a published OAuth app. That app is created in the Claude Console, with client authentication, an operator service account, and a default workspace set on its **Client authentication** tab. Choosing "Bill and link to organizations" under **What the app can do** and accepting the Linked Billing Terms are also part of setting up linked billing, which is in beta.